Analysts at an insurance brokerage on Claude Enterprise work with Claude inside spreadsheets, slide decks, and email. The developer who runs the company's transcript export has been asking them to paste conversations into a shared folder by hand.

The Compliance API can replace the folder. On August 26, 2026, its local session endpoints, which cover sessions on users' machines, began also returning Claude for Microsoft 365 sessions in Excel, PowerPoint, Word, and Outlook, along with Claude Science sessions. The addition was in beta for Claude Enterprise organizations and used the existing Compliance Access Key with the `read:compliance_user_data` scope.

```
GET /v1/compliance/apps/sessions/local
GET /v1/compliance/apps/sessions/local/{session_id}/messages
```

The first call lists sessions and the second returns a transcript. To tell products apart, check `product_surface`: Claude Science sessions have the value `claude_science`, and Microsoft 365 sessions have values beginning with `office_agents`, so match those by prefix.